Read and Edit rules in Claude Code's `permissions.deny` setting, such as `Read(./.env)`, apply to Claude's built-in file tools and also to some Bash commands, such as `cat .env`. They don't catch every command. A script that opens files itself can still reach a matching file, and so can a command that reads files without naming them, such as `grep -r pattern .`, unless the sandbox blocks it. For enforcement at the operating-system level, enable the Claude Code sandbox.